**Briefing: stale, superseded, declined and no-bid are four different things**

The intake form contract in the claude-for-manufacturing plugin uses several values that can sound like "stop". They come from different fields, and `quote-build`, which consumes the form in Chain 1 (RFQ to quote), responds to each differently.

*Declined* is a human ruling. Chain 1 has four gates: Gate 1 sends the open questions at step 4, Gate 2 is the estimator's bid/no-bid confirmation at step 5, Gate 3 confirms the design, tolerance reading and operation list at step 8, and Gate 4 releases the quote at step 11. When `bid_decision_state` is `declined`, the estimator has turned the inquiry down and `quote-build` blocks it. Reopening counts as a fresh decision, not as quoting.

*Superseded* describes the inquiry's life cycle. An `inquiry_state` of `superseded` means a later revision exists, so this form is blocked and the newer one is quoted.

*Stale* is also an `inquiry_state` value, set when the inquiry is waiting on a quiet customer. It does not block. `quote-build` either quotes with exclusions that name the unanswered questions or does not quote, and the contract's instruction is "Never read stale as declined".

*No-bid* is only advice. A `recommendation` of `no_bid` is not a decision, and the quote proceeds if the estimator says to. A `partial` recommendation sends `quote-build` to each line's `line_recommendation`, and it quotes the lines whose decision is not `declined`.

One further condition blocks the entire inquiry regardless of these states. If `field_sources`, the map from each field to where it came from, is absent, `quote-build` stops, because the estimator has no provenance against which to verify anything.